**Q: What happens, step by step, once tres-report-analyzer gets a file?**

The tres-report-analyzer skill, part of the TRES Finance plugin for Claude Code, handles an exported TRES Finance XLSX report in three steps. First, it identifies which type of report the file is, using the workbook's tab names and column headers. Second, it runs an analysis script that performs checks specific to that report type. Third, it presents the findings in a structured summary with the most important items placed first. Identification comes before analysis because the checks depend on which report was uploaded.